**Decision guide: does AI Fluency for Scientists (beta) fit your need?**

Use these checks to decide whether the Claude Academy course AI Fluency for Scientists (beta) suits you.

*Check your field and background.* The course is written for working life scientists in bench, computational or clinical roles. Someone who has never used AI qualifies, because no experience is required.

*Check your time.* Lessons run from 2 to 7 minutes each. Most of them are exercises that you carry out in Claude, so expect to practice more than you read.

*Check your problem against what the course covers.*

- **You are unsure what to share.** The course has you plan, before you give an AI your work, how you will collaborate with it and which data you feel comfortable sharing. It also teaches how to get help analyzing sensitive data without sharing that data.
- **The answers you get are generic.** According to the course, AIs tend to answer generically unless they have context about your work. It shows what an AI needs to know and how to make that context persist between sessions.
- **You cannot verify the answers.** You learn to ask for answers that you can check, with the code, assumptions and sources shown.
- **AI saves time only while you sit with it.** In a chat you direct every step, which explains the limit. The section "Learn to work agentically" teaches you to hand off a whole workflow and test whether you can trust the result. You leave it with a tested skill that does part of your work the way you would, and an agent that reports on your field every week.